**Q: How do I tell whether an agent in my Bedrock list is archived? I was looking for a true/false flag and can't find one.**

Check the `archived_at` field instead of a boolean. On an agent list item for Claude Managed Agents on Amazon Bedrock (beta), `archived_at` holds the date-time when the agent was archived, and it's null if the agent isn't archived. An agent that hasn't been archived appears as:

```json
"archived_at": null
```

So a non-null value answers both whether and when. To see such values in List Agents (`GET /anthropic/v1/agents`), set the `include_archived` query parameter to true. It defaults to false, which leaves archived agents out of the results.